**Q: Our old EFS bucket has said "Draining" for weeks. I assumed it flips to something else once Anthropic is done with it?**

It doesn't end by itself. In Enterprise Frontier Safeguards (EFS, in beta), **Draining** in **Storage destinations** means that no workspace uses your Amazon S3 bucket now, but one did. To end the status when you're retiring the bucket, delete the storage destination, which is the bucket's entry in that list. Until then, keep the bucket and Anthropic's access to it. Claude Platform on AWS is the exception: a storage destination can't be deleted there once a workspace has used it, so the bucket stays **Draining**. On that platform, plan to keep the bucket and Anthropic's access to it.